**Beginner here. I sent a huge request to the Claude API and it failed, and another time I got "not found." Are there named exceptions for mistakes like these?**

Yes, each of the common 4xx statuses has a class. Java and PHP share the same names, and Ruby swaps the `Exception` suffix for `Error`:

| Status | Java and PHP SDKs | Ruby SDK |
| --- | --- | --- |
| 400 | `BadRequestException` | `BadRequestError` |
| 404 | `NotFoundException` | `NotFoundError` |
| 409 | `ConflictException` | `ConflictError` |
| 413 | `ContentTooLargeException` | `ContentTooLargeError` |
| 422 | `UnprocessableEntityException` | `UnprocessableEntityError` |

An oversized request returns 413 `request_too_large`, so catch the content-too-large class for it. On the first-party Claude API, the Messages API limit is 128 MB. Your "not found" failure is a 404, while a 400 usually points to the format or content of the request.